Files attached to Evernote notes can be downloaded through an AI tool connected to the account, and new files can be uploaded through the same connection. The two tools whose names refer to attachments are `get_attachment` and `finalize_attachment`. They belong to the Evernote MCP server, the link between an Evernote account and AI tools, and they appear in the tool list on the Evernote plugin's page in the Claude marketplace.